Claude's PowerPoint Skill, requested with the skill ID `pptx`, generates professional presentations with multiple slides, charts and formatted text. The Claude Cookbook notebook "Claude Skills for financial applications" (October 15, 2025) calls such decks a fit for board meetings or investor updates. Its example, run on `claude-sonnet-5-5` through the beta Messages API, is a 4-slide executive summary of Q4 2024 financial results.